Memory and Instructions are two entries in the Customize menu of the Claude Code VS Code extension, both added in version 2.1.274 on September 17, 2026. Memory shows the auto-memory toggles, the saved memories and the memory folders. Instructions is where the CLAUDE.md files are edited.